**Q: My sector moves on trade shows and monthly data prints as much as on earnings. Would the catalyst-calendar skill pick those up?**

Both belong to its industry events category. The catalyst-calendar skill, part of the equity-research plugin in anthropics/financial-services, tracks four types of industry event. Major conferences come first, with their dates and which companies are presenting. Trade shows and expos are the second type. The third covers regulatory comment periods or rulings. Industry data releases make up the fourth, and the skill gives monthly sales and traffic as examples. Industry events are gathered in step two of the workflow, together with earnings and financial events, corporate events and macro events.